A renovation-quoting app asks the model how long it will take to draft permits, supplier lists, and schedules. Since switching from Claude Opus 5.5 to Claude Opus 5.6, the estimates look far too short for the office staff who do the job.

Time estimates from Claude Opus 5.6 usually assume that the model does the work itself. When people will do it, the prompt should say so, for example: "Two office staff members will complete these tasks; estimate their time."

Three other differences from Claude Opus 5.5 justify a prompt review. Claude Opus 5.6 writes more concisely, can read more on research tasks, and can start calling tools before it states a plan. The guide Prompting Claude Opus 5.6 explains how to steer these behaviors.